# Decision guide: which List Agents option answers your question on Amazon Bedrock?

Claude Managed Agents (beta) exposes List Agents on Amazon Bedrock as `GET https://bedrock.$AWS_REGION.amazonaws.com/anthropic/v1/agents`. It has five optional query parameters: `created_at[gte]`, `created_at[lte]`, `include_archived`, `limit` and `page`. Some questions are answered by a parameter, and others by a field in the returned items.

| Question | What to use |
|---|---|
| Which agents are not archived? | Leave `include_archived` unset, since it defaults to false and archived agents are excluded. |
| Which agents were archived, and when? | Send `include_archived=true`, then keep the items whose `archived_at` is a date-time instead of null. |
| Which agents were created on or after a date? | Set `created_at[gte]` to that date-time. |
| Which agents already existed by a date? | Set `created_at[lte]`, which includes agents created at that exact instant. |
| Which agents changed recently? | Compare each item's `updated_at`, the time its version was written. |
| Which model does an agent use? | Read `model.id`, for example `us.anthropic.claude-sonnet-5-5`. |

The question about recent changes deserves care. An item's `created_at` is the time version 1 was created and is the same on every version, so it reveals nothing about later edits. None of the five parameters filters on `updated_at`, which leaves that comparison to your own code.

The model question works similarly. The `model` object in a list contains the model's `id` and nothing more, and selecting agents by model means checking that value in each item.

For combined questions, such as archived agents created within one week, send both inclusive time bounds together with `include_archived=true` and then examine `archived_at`.